A QA tester asks what happens when a customer gives the device's serial number only in a follow-up message, or gives one that matches nothing. In the support-desk example of anthropics/single-agent-loop-kit, those two cases are tasks t18 and t19, and neither has been run on a real model.

Both came out of the as-tool example run of 2026-10-09. At the check-in after the baseline, the session found two gaps in the eval: no task where the serial number arrives on a second turn, and none for a serial number that does not exist. The person went ahead without them, so that run is scored on t01 to t17 only. The gaps were known and left open, and the recorded results say nothing about either case.